An appliance-manual Q&A tool sends the same long manual with most questions, so a large share of its input is read from the prompt cache. It uses two models, one far busier than the other. The developer is filling in the **Request higher limits** form on Claude Platform on AWS and isn't sure what to type.

Under **Peak tokens per minute**, the form wants the busiest-minute **Input** and **Output** counts, not totals for a day. Cache-read tokens stay out of **Input**, because for most models they don't count toward input-token limits. If a peak minute has 500,000 input tokens and 400,000 come from cache, she enters 100,000.

Those figures apply to each model chosen. For the quieter model, she writes its own numbers in **What are you building, and why do you need higher limits?**